**The one report-derived value the fix job acts on**

Only one value taken from the security report is acted on in the fix record of the Claude Security plugin for Claude Code: the finding identifier, an `F` followed by one to nine digits (`^F[0-9]{1,9}$`). The finding's title is carried along as a quotation. An outcome is recorded too, chosen from `patch_written`, `declined` and `skipped_stale`.

```json
"id": "F3",
"title": "Path traversal in attachment download",
"status": "declined"
```

These are the `id`, `title` and `status` fields, which no entry in the `units` array of `patches.json` may go without.